**Q: As a commercial lawyer, I'm curious what Claude does in Anthropic's contract redlining setup. Is it only a diff?**

It does more than compare text. In the workflow Anthropic described in December 2025, Claude compares document versions in tools like Google Docs and Office 365, highlights the changes and recommends language from the legal team's commercial playbook. Team members also figured out how to have Claude work inside Google Docs, where it comments with suggested edits in real time. A reviewer can ask directly in the document, "Hey Claude, do you think this language would meet our needs?" and get immediate feedback. Mark Pike, a product lawyer at Anthropic, said it "saves us hours of manual comparison."